**Which SDK release knows a newer model name**

Aisha is building a model comparison tool for her research group. Her project uses an older Anthropic TypeScript SDK, version 0.131.0, and she wants to know how far to upgrade so that three newer Claude models are part of the SDK.

The models arrived in two releases. Version 0.132.0 (2026-10-07) added `claude-haiku-5-5`, together with typed tool calls for the computer and browser toolsets. Version 1.7.0 (2026-11-09) added `claude-fable-5-2` and `claude-mythos-5-2`.

If Aisha only wants `claude-haiku-5-5`, version 0.132.0 is enough. Covering all three means moving to 1.7.0, and that path crosses version 1.0.0 (2026-10-21), whose support for API version 2026-10-21 was marked as a breaking change. She should plan testing time for that larger jump.